# Decision guide: which gateway should sit in front of Claude Code?

A gateway is a proxy that your organization runs between Claude Code and a model provider. You can deploy Anthropic's own or use one that you already operate.

**Choose Claude apps gateway if you want Anthropic's self-hosted option.** It ships inside the `claude` binary. Five upstreams are available to it: Amazon Bedrock, Claude Platform on AWS, Google Cloud, Microsoft Foundry and the Anthropic API. It suits a team that wants the following:

- Developers sign in through `/login` with the corporate identity provider (IdP).
- The gateway enforces model access and managed settings according to IdP group.
- Usage metrics are emitted in OpenTelemetry Protocol (OTLP) form to your own observability stack.

**Keep your existing LLM gateway or API gateway if you already run one.** Claude Code can use it in place of Claude apps gateway. Anthropic does not endorse, maintain or audit other gateway products.

**Do you expect to switch providers later?** With Claude apps gateway, the provider can change without touching developer machines. Another gateway gives you the same benefit if it exposes a single Anthropic-format endpoint. The provider may be Anthropic's API or a cloud provider such as Amazon Bedrock, Google Cloud's Agent Platform or Microsoft Foundry.

**Are you planning for CI?** Signing in to Claude apps gateway is a browser single sign-on (SSO) step that a developer approves. CI pipelines should therefore go straight to the upstream, for example Amazon Bedrock.

**Do you hope to reach non-Claude models?** Neither choice helps. Anthropic does not support routing Claude Code to non-Claude models through any gateway.